**Q: Do we have to opt in to those interactive pages that Claude Desktop saves on users' computers? We run a third-party deployment and haven't configured anything for them.**

No opt-in is needed, because they are on when the key is unset. Those pages are called live artifacts: interactive pages that Claude saves on people's computers. Claude Desktop v18.57950.1 (2026-12-08) added the `liveArtifactsEnabled` key for third-party (3P) deployments to control them.

Set `liveArtifactsEnabled` to `false` to turn live artifacts off. Consider what people have already made before you do, since existing live artifacts then show only as a saved picture.